**A colleague told me version pinning is only for skills we upload ourselves, and Anthropic's always float. True?**

That's mistaken. In Claude Managed Agents (beta), the `version` field of an entry in the agent's `skills` array applies to Anthropic's pre-built skills and to custom skills alike. The C# and Go SDKs name it `Version`. You can set it to a specific version to pin the skill, or to `latest`.

The field is optional and defaults to `latest` when you omit it. These two Python entries therefore request the same thing:

```python
{"type": "anthropic", "skill_id": "pdf"}
{"type": "anthropic", "skill_id": "pdf", "version": "latest"}
```

To hold a skill of either type at one version, give that version explicitly.